If an answer built from a fetched webpage or PDF should cite that content, the Messages API request has to opt in on the web fetch tool entry. This option belongs to the Messages API; the Managed Agents version of web fetch does not offer it. The setting to add is `"citations": {"enabled": true}`, as in this Python SDK `tools` value:

```python
tools = [
    {
        "type": "web_fetch_20250910",
        "name": "web_fetch",
        "citations": {"enabled": True},
    }
]
```